**What gets deducted between revenue and EBIT in the model-builder plugin's income statement, and which lines show a percent of revenue?**

In the formula reference of the 3-statement-model skill (model-builder plugin, anthropics/financial-services), the income statement opens with Net Revenue and its growth %. Subtracting Cost of Revenue gives Gross Profit. Five expenses then come off to reach EBIT: S&M, G&A, R&D, D&A and stock-based compensation (SBC).

Cost of Revenue, S&M, G&A, R&D and SBC each carry a "% of Net Revenue" line beneath them; D&A has no such line in the layout. Margin lines appear for four subtotals: Gross Margin %, EBIT Margin %, EBITDA Margin % and Net Income Margin %.